**Our monitoring app keeps a stream open on sessions that can sit silent for half an hour. Will a self-hosted Claude Managed Agents server leave it connected?**

Not with the default. The server closes a client's event stream once it has gone `limits.event_stream_idle_timeout` without an event, and that value is `10m` unless you change it. A half-hour silence runs well past that.

Raise the setting (`CMA_LIMITS__EVENT_STREAM_IDLE_TIMEOUT` is its environment variable) to a duration longer than your quiet periods, such as `45m`. The value must be greater than zero, so `0` isn't available as a way to switch the timeout off. Take care with the similarly named `limits.stream_idle_timeout`, which applies to a model call's response and has its own default of `5m`.